No clock ends the wait when a tool call on Claude Managed Agents (beta) needs approval and nobody responds. For a job that runs with no one present, build a client that handles this state, either by replying to the held calls or by interrupting the session; without one, a paused session waits indefinitely. If the session uses async tools, the agent can carry on with other work while the one call awaits its answer.